# How to update a Compliance API Activity Feed reader for the December 2026 changes

The Activity Feed is the Compliance API's record of activities in an organization. A program that reads it should account for four points.

1. **Stop paging on `has_more`.** A page can hold fewer activities than `limit`, so a short page doesn't mark the end of the feed. Keep requesting pages until `has_more` is `false`.

2. **Expect more activity types from a key restricted to one organization.** Such a key now returns sign-ins, sign-outs, and changes to the parent organization's security settings. The rollout, announced December 8, 2026, reaches parent organizations gradually, so yours may not show them yet. A reader that uses a parent organization key gets the same activities as before.

3. **Pick up file labels.** The feed shows the Microsoft Purview sensitivity labels, known as MIP labels, of files that members upload to a chat or project. For files in chats, the file metadata endpoint and the chat messages endpoint can return the labels too. Labels are in beta for Claude Enterprise organizations.

4. **Pair connector decisions with connector data.** The feed records the approvals, denials, and blocks that Enterprise Admin API keys make. To read the organization's connectors and connector requests themselves, call the Admin API's Connectors API with a Compliance Access Key that has the `read:compliance_org_data` scope. The Connectors API is in beta for Claude Enterprise organizations.